**Q: Using `CLAUDE_CODE_OAUTH_TOKEN`. Ran `/logout`, came back, and got the approval prompt again though our admin changed nothing. Why?**

Logging out removed the place where the approval lived. When Claude Code fetches server-managed settings with a credential such as `CLAUDE_CODE_OAUTH_TOKEN` or an API key, it keeps one approval for the delivered settings, stored with the cached copy of those settings in your configuration directory (`~/.claude` unless `CLAUDE_CONFIG_DIR` is set). Both `/logout` and `claude auth logout` delete that cached copy, so the security approval dialog appears again afterward. The other trigger for these credentials is a change to the settings that require approval.